**What exactly should I make writable?**

*The log says `the worker host must make this mount path writable`. I'm fairly new to Linux and to Claude Managed Agents, and this is a self-hosted SDK worker with a memory store.*

The path is `/mnt/memory`. The SDK worker (Python, TypeScript or Go) downloads each attached memory store into its own directory under it, and the user your worker runs as lacks permission to create those directories. The message appears together with `cannot create the memory store's folder`.

Create the directory and give that user ownership, replacing `<worker-user>` with the real account name:

```bash
mkdir -p /mnt/memory && chown <worker-user> /mnt/memory
```

A session already left `idle` by this error needs a `user.interrupt` afterward, so that the next claim retries the mount.